**Finishing update setup a few days late**

Ines submitted her firm's Claude plugin for architecture meeting notes on Friday and kept the default update option. She couldn't finish connecting it, because she can push to the repository but doesn't administer it.

Setting up the **GitHub push webhook** for a plugin submitted to Anthropic's directory requires admin access to the repository on GitHub. There are two places to do it. Right after submitting, the **Plugin submitted for review** page offers **Set up push updates** to anyone who kept the webhook option. Later, the developer opens the plugin from **Submissions** in the developer portal at claude.ai/directory/manage and selects **Set up** under **Updates** on the **Settings** tab. Once Ines has admin access, she takes the second route.